To initialize the Zoom Meeting SDK in a React Native project, the `<App />` element is wrapped in a provider component that receives the SDK configuration. The partner-built Zoom plugin for Claude, hosted in anthropics/knowledge-work-plugins, shows the pattern in its Meeting SDK React Native setup guide:

```tsx
import { ZoomSDKProvider } from '@zoom/meetingsdk-react-native';

<ZoomSDKProvider
  config={{
    jwtToken: '<MEETING_SDK_JWT>',
    domain: 'zoom.us',
    enableLog: true,
    logSize: 5,
  }}
>
  <App />
</ZoomSDKProvider>
```

That provider is `ZoomSDKProvider`, imported from the package `@zoom/meetingsdk-react-native`.